**If I hand-edit a source file that Claude Code already read, doesn't that invalidate the cache for that file?**

No, and there is no per-file cache to invalidate. Claude Code's prompt caching works on the prefix, meaning the start of each request, matched exactly against what the API processed recently. When Claude read your file, a copy of its contents entered the conversation. Changing the file on disk afterward doesn't alter that copy, so the request's earlier content is identical and the cached prefix survives. You can keep editing already-read source files in your repository during a session without triggering a cache rebuild.